Plugin hooks and workflow scripts in Claude Code received a nesting limit in version 2.1.299 (October 14, 2026). A value that either one hands back is refused if it nests deeper than 28,000 levels, and the resulting error names the limit. For workflow scripts this was a reduction, since they had allowed values nested up to 100,000 levels before that release.